**Our GC thinks anything a Claude for Legal plugin produces still needs a lawyer's review before we rely on it. Is she correct?**

She is. The QUICKSTART.md in Anthropic's anthropics/claude-for-legal repository states: "Every output is a draft for attorney review." It describes three things the plugins do to support that review: they flag what they're unsure about, they mark citations by source, and they gate anything irreversible. A lawyer then reviews, verifies and takes responsibility. The guide says the plugins make that review faster, and it is explicit that they don't replace it.